# How to use a Windows machine as the remote end of Claude Desktop SSH sessions

In an SSH session, Claude Desktop runs Claude Code on a remote machine and by default installs a helper program there with it. Both work differently on Windows than on a Linux or macOS remote machine, and these steps account for that.

1. **Use Microsoft's OpenSSH Server.** This is the SSH server to run on a Windows remote machine.

2. **Check the shell that the SSH server starts.** It can be `cmd.exe`, Windows PowerShell 5.1, or Git Bash.

3. **Plan for commands that run without a sandbox.** Claude Code runs on native Windows on this machine, and there it runs commands unsandboxed.

4. **Know what a disconnect does.** With Microsoft's OpenSSH Server 9.5, a task keeps running while Claude Desktop is disconnected. The same holds for any other SSH server that lets a program outlive the connection that started it.

5. **Look for leftover processes after a session ends.** Programs that Claude Code started can keep running, so check the machine for them. The helper in `~/.claude/remote/` doesn't stop on its own either.

6. **Use the SSH server's log to see who connected.** Read it on the Windows machine. Logins from Claude Desktop appear there in the same form as logins from a terminal.